**Why a re-authorization request can hold more than the 403 named**

A developer whose MCP server returns a `403` `insufficient_scope` challenge to Claude may see the following authorization request ask for additional scopes. Claude combines the scopes in that challenge's `scope` parameter with a second set taken from earlier in the OAuth flow. That set comes from the `scope` parameter of the first `401` `WWW-Authenticate` header, and if the `401` carried no such parameter, from `scopes_supported` in the server's protected resource metadata, its RFC 9728 document. This second set is called the discovery scope.